**Verifying CMA sandbox network isolation by hand**

Network isolation of CMA sandbox pods on Kubernetes needs a manual test with four parts. From a sandbox pod, three targets must be unreachable: another sandbox pod, `169.254.169.254` and the cluster's API server. One must be reachable: the dispatcher, at the value of `-service-host`. The work falls to the operator because this version of `cma-dispatcher` has not implemented its network policy enforcement check, which fails and says so. To downgrade that failure to a warning, pass `-skip-network-probe`.